Months ago, Ingrid put a token in her shell profile and forgot about it. Now her coding assistant fails with 401 errors, although a stored login also exists on the machine, and she expected that login to take over.

Claude Code doesn't switch in this case. When it authenticates with the `CLAUDE_CODE_OAUTH_TOKEN` environment variable, it keeps sending that value after a 401 instead of moving to a stored login's token. Ingrid can confirm the credential with `/status`, which shows an `Auth token` row reading `CLAUDE_CODE_OAUTH_TOKEN`.

She has two ways out. One is to generate a fresh long-lived token with `claude setup-token` and restart Claude Code with the new value. The other is to unset the variable and run `/login`. Versions before v2.1.225 behaved differently and could replace the variable's value mid-session with a stored login's short-lived token.